`global` is the prefix at the start of `global.anthropic.claude-sonnet-5-6`, the ID that Amazon Bedrock uses for Claude Sonnet 5.6. It permits AWS to route requests worldwide. Keeping requests within a single geography takes that geography's own prefix instead. Claude Sonnet 5.6 might not accept the prefix an application uses today, so check which prefixes the model takes before making the switch.